After a build, the `build-agent` skill in Anthropic's Small Business plugin lists follow-ups that Claude can offer the owner. Apart from `build-connector`, which applies when a tool isn't connected, there are two. "Brief me" folds the new skill's output into the daily picture. "Monday brief" applies if the new skill should feed the weekly one. Claude is told to offer at most three follow-ups and to skip any offer that the owner already declined in that session.